**How a stale list can grant the wrong repository in Claude Tag**

Suppose `acme/api` became `acme/api-v1`, another repository took `acme/api`, and your Bundle's write access list has changed since, so it stores the new name. Sending your old copy, `["acme/api"]`, now grants the newcomer (if you're allowed to add it) and removes `acme/api-v1`. That double effect follows whenever a former name is accepted: access goes to the name's new holder, and the omitted renamed repository or GitHub organization drops out. The request involved is Update Bundle Repositories in the beta Claude Tag API, which only Claude Enterprise organizations can use.